Over two weeks, an agent has been extending a volunteer sign-up site for a food bank, one sitting per evening. On day nine someone notices that the "Join shift" button broke on day five, even though every code change had looked fine when read.

The agent uses Claude Opus 5.5 on the Claude API with the computer use tool, so it can open the site and operate it as a visitor would. For agents whose work spans multiple sessions, end-to-end verification should run at the start of each session as well as after implementation. Here that means opening the site in a browser and completing a sign-up before any new work begins. Browser-based checks catch regressions left by prior sessions that code-level review alone misses. Anthropic's engineering article "Effective harnesses for long-running agents" gives more detail.